# Worked Example: An MCP Client Meets a Missing Scope

A Model Context Protocol (MCP) client named ExampleClient acts for a user against `mcp.example.com` over HTTP, using protocol version 2026-07-28. It holds an access token whose scopes do not cover writing files.

**Step 1: list the tools.** The client sends a JSON-RPC request with its bearer token:

```http
POST /mcp HTTP/1.1
Host: mcp.example.com
Authorization: Bearer eyJhbGciOiJIUzI1NiIs...
Content-Type: application/json
Accept: application/json, text/event-stream
MCP-Protocol-Version: 2026-07-28
Mcp-Method: tools/list

{"jsonrpc": "2.0", "id": 1, "method": "tools/list",
 "params": {"_meta": {
   "io.modelcontextprotocol/protocolVersion": "2026-07-28",
   "io.modelcontextprotocol/clientInfo": {"name": "ExampleClient", "version": "1.0.0"},
   "io.modelcontextprotocol/clientCapabilities": {}}}}
```

The protocol version appears in both a header and `_meta`, and the `Mcp-Method` header holds the same value as the body's `method`.

**Step 2: attempt a write.** A later operation writes a file, and the server refuses:

```http
HTTP/1.1 403 Forbidden
WWW-Authenticate: Bearer error="insufficient_scope",
                         scope="files:write",
                         resource_metadata="https://mcp.example.com/.well-known/oauth-protected-resource",
                         error_description="File write permission required for this operation"
```

**Step 3: interpret the status.** MCP servers MUST use appropriate codes. A 401 would have meant that authorization was required or the token was invalid, and a 400 would have meant a malformed authorization request. The 403 signals invalid scopes or insufficient permissions, and `error` identifies insufficient scope here.

**Step 4: choose the scopes to request.** The challenge names only `files:write`, the scope this operation needs. Servers are not obliged to repeat what was granted earlier, and keeping scopes across operations is the client's responsibility. In the Step-Up Authorization Flow, the procedure for obtaining a token with more scopes, ExampleClient computes the union of its previously requested scopes and `files:write`, which preserves earlier permissions.

**Step 5: re-authorize and retry.** The client retries the original request no more than a few times and treats continued failure as permanent.